An operations engineer at a sales training firm reads her logs and sees the same Zoom recording requested again and again, with the server reporting each time that the file isn't there. She wants her script to give up at once in that case.

The Zoom plugin's Recording Download Pipeline guide, in the anthropics/knowledge-work-plugins repository, treats an HTTP 404 during a recording download as a permanent error that shouldn't be retried. Its `downloadWithRetry` function runs the transfer inside the `async-retry` package, which hands the wrapped function a `bail` argument. On a 404, the code calls `bail(new Error('Recording not found'))` and then returns, so it never reaches the line that rethrows an error for another attempt. The check sits first in the `catch` block:

```javascript
// Don't retry on permanent errors
if (error.response?.status === 404) {
  bail(new Error('Recording not found'));
  return;
}
```